**Custom instruction inputs of claude-code-security-review**

`false-positive-filtering-instructions` and `custom-security-scan-instructions` are optional inputs of the claude-code-security-review GitHub Action. Each takes the path to a text file, and neither has a default. The file given to `false-positive-filtering-instructions` holds custom false positive filtering instructions. The file given to `custom-security-scan-instructions` holds custom security scan instructions, which are appended to the audit prompt.